Claude Code self-hosted environments, announced by Anthropic in public beta on Aug 6, 2026, run sessions on infrastructure that the organization owns. Each session runs inside the organization's own network rather than on Anthropic's infrastructure. Anthropic describes that placement as close to three things the organization already has: its internal services, its toolchains and its security controls.